One mistyped value during installation left a podcast network's developer with a tunnel install that had stored the wrong domain. An earlier abandoned attempt had also left a certificate authority that nothing uses. Her first idea was to archive the tunnel and begin from zero.

MCP tunnels in Claude Enterprise have narrower fixes for each problem:

- **Wrong domain or ID:** the value that setup stored can be corrected.
- **Unused CA (certificate authority):** revoking it is a setup repair.
- **Setup that needs another pass:** running setup again is also a setup repair.

She corrects the stored domain and revokes the leftover CA. Starting over would cost more. Archiving a tunnel is permanent, and a new tunnel's domain gives each connector a new URL, so an Owner would have to add the connectors again and members would have to reconnect.